A wait of up to 30 minutes before a scheduled run begins is expected on self-hosted Claude Managed Agents when all servers are busy, because messages from people are handled first. The run does start afterward, and multiple due times that pass in the meantime collapse into a single run. Teams that see these delays frequently can add a server or increase `scheduler.max_concurrent_turns`.